**`slack_parent_channel` under `sources.model` and `sources.reply_mode`**

`sources.model.slack_parent_channel` and `sources.reply_mode.slack_parent_channel` are nested members of the `anthropic_beta_claude_tag_slack_workspace` data source, which the public-beta Anthropic Terraform provider uses to read a connected Slack workspace. They are among the settings levels that `sources` can name as the origin of a setting's value. Each holds a read-only String named `slack_channel_id`. Here that attribute carries the parent channel's identifier, and its value starts with `slch_`.

```
sources.model.slack_parent_channel.slack_channel_id        # parent channel, slch_ prefix
sources.reply_mode.slack_parent_channel.slack_channel_id   # parent channel, slch_ prefix
```